A buyer needs quotes for bar stock, but the plant never supplied its approved vendor list. In Claude for Manufacturing, `supplier-quote-request` then draws candidates from ERP vendors only, each flagged as not confirmed approved. If standards and clauses are also missing, it lists the clauses found on the part record and flags the set as unverified.

Two other gaps get the same treatment. Without a capability profile describing what the plant can make, the bid/no-bid call in `customer-inquiry-intake` degrades to a constraint-free recommendation and must say so. Without approved normalizations, the data fixes the plant has accepted, `data-consolidate`, `morning-plant-pulse` and `daily-production-report` propose every fix again and mark every affected figure provisional.